An employee's position of Below, At or Above is reported next to their current base and the band's minimum, midpoint and maximum, but only when the user has provided data. That Band Analysis table sits between a Market Benchmarks table, which carries a line naming its sources, and a closing list:

```markdown
### Recommendations
- [Specific compensation recommendations]
- [Equity considerations]
- [Retention risks if applicable]
```

Together these form the report template of the `/comp-analysis` skill in Anthropic's HR plugin.